**Q: Y-axis tick reads `6.838607594936709` on my eval Summary chart (claude-api skill, full viewer). Normal?**

No, that tick means a formatter is missing. On the Summary chart of the full eval report, built by `build-report.mjs`, the y-axis ticks should be short numbers that a reader can take in at a glance. A long unrounded decimal is a rendering bug to catch before anyone else sees `report.html`. Problems of this kind in the report are fixed in `_state.json` or in the runner's `grade` output. After the fix, rebuild the report from `.claude/hillclimb/<flow>/`, open it again, and confirm that the ticks are now short and readable.